A travel-itinerary startup moved from Claude Sonnet 4.6 to Claude Sonnet 5. It was happy with what the older model produced at its thorough setting and now wants to trim costs while staying near that quality.

The control is effort, `output_config.effort` in the Messages API, which governs token spending. On Claude Sonnet 5, `medium` is a cost-saving step down from the default and is comparable to Claude Sonnet 4.6 at `high`. In the Python SDK, pass `output_config={"effort": "medium"}` with `model="claude-sonnet-5"`.

Without a value, Claude Sonnet 5 runs at `high` on the Claude API and Claude Code, which suits complex reasoning, coding and agentic tasks. The other levels have their own uses: `xhigh` handles the hardest coding and agentic tasks, `low` serves high-volume or latency-sensitive chat and non-coding work, and `max` gives the highest capability with no constraints on token spending.